# Questions about combining Claude Code skills

**Can I run two skills from one message?**
Yes, at the Claude Code prompt in your terminal. Start the message with both names: `/write-tests /fix-issue 123` loads the two skills and gives each `123` as `$ARGUMENTS`, the placeholder that holds invocation text.

**Does the same line work in a script?**
No. With `claude -p` or the Agent SDK, only the first skill loads, and everything after its name becomes its arguments.

**How many can I stack?**
The first skill plus up to five more. Expansion halts at the first token that isn't an inline user-invocable skill, and from that token onward the line is argument text shared by all expanded skills.

**Why didn't my `pr-summary` skill load when I stacked it second?**
It probably looks like this:

```yaml
---
name: pr-summary
description: Summarize changes in a pull request
context: fork
agent: Explore
allowed-tools: Bash(gh *)
---

## Pull request context
- PR diff: !`gh pr diff`
- PR comments: !`gh pr view --comments`
- Changed files: !`gh pr diff --name-only`

## Your task
Summarize this pull request...
```

Invoked alone, its GitHub CLI commands run first and their output fills the prompt. But `context: fork` makes it a forked subagent, and a forked skill ends a stack, as `/code-review` does. `/loop` ends one too, since its arguments may start with another command. In `/write-tests /pr-summary`, the text `/pr-summary` is passed to `write-tests` as arguments.

**How do I ask for deeper reasoning from a skill?**
Write `ultrathink` somewhere in the skill's content. Its position doesn't matter.